**Late results lead the continue request**

Late results, the outputs of async tool calls delivered in a later request, follow two placement rules on a Claude Messages API message thread (beta). The result belongs in the first message of the continue request, and inside that message it precedes any text. In this Python example, `late_result` and `note` stand for a result block and a text block that your code built.

```python
reply = client.beta.messages.create(
    model="claude-opus-5-6", max_tokens=16000,
    messages=[{"role": "user", "content": [late_result, note]}],  # result first
    thread={"type": "continue", "previous_message_id": previous_id},
    betas=["message-threads-2026-08-12"],
)
```